Booking a meeting, posting a message to chat, updating a record, and drafting or sending an email are tasks a salesperson can hand to Claude. Each of these happens when the user asks for it. The plugin that carries them out is Sales, listed in the Claude marketplace at claude.com/marketplace/plugins/sales, which works with the CRM (customer relationship management), email, calendar and chat tools a team already uses.